Simple Chat App is a minimal chat application that demonstrates the Claude Agent SDK. It lives in the `simple-chatapp` directory of the GitHub repository anthropics/claude-agent-sdk-demos. Its README describes it as a demo with a React frontend and an Express backend, and calls it an example app for demonstration purposes. The README also lists changes to consider before production use, including isolating the Agent SDK, persistent storage, transcript syncing and authentication.